**Can I choose my own ID for a Claude Code conversation? Something readable like "nightly-build"?**

You can choose the ID, but not that one. The Claude Code CLI flag `--session-id` makes the conversation use a session ID that you supply, and the value must be a valid UUID:

```bash
claude --session-id "550e8400-e29b-41d4-a716-446655440000"
```

A string such as `nightly-build` isn't a UUID, so it doesn't qualify. When what you want is a readable label, give the session a display name with `--name` (short form `-n`) instead. That name shows in `/resume` and the terminal title, and `claude --resume <name>` brings the named session back.